An associate has been told to gather material for her fund's application to work with Anthropic, and she needs to know what the reviewers will weigh so that she collects the right information.

Anthropic says it considers multiple factors when evaluating venture capital (VC) firms for the Anthropic VC Partner Program, its program for partnering with firms that back fast-growing, AI-native startups. It names three. The first is fund performance and market traction. The second is the maturity and scope of the fund's AI investment strategy. The third is existing Claude adoption and integration among portfolio companies, the startups that the fund has invested in.

These three give the associate her starting points, but Anthropic introduces them with the words "including but not limited to," so other factors may count as well. Anthropic determines eligibility at its sole discretion and reserves the right to modify these criteria.